**What top-level fields should I expect when I parse a Get Federation Rule response? I'm mostly after naming, issuer, token and workspace settings.**

The example 200 response from the Claude API's Get Federation Rule endpoint (`GET /v1/organizations/federation_rules/{federation_rule_id}`), a `BetaFederationRule` object, covers all four areas. For naming there are `id`, `name` and `description`. The issuer appears as `issuer_id` and `issuer_name`. The token-related fields are `oauth_scope` and `token_lifetime_seconds`. Workspace settings show up as `applies_to_all_workspaces`, `workspace_ids` and the legacy `workspace_id`. An `attributes` object is present too.

As for shapes in that example, `applies_to_all_workspaces` is the boolean `true`, `workspace_ids` is an array of strings, `token_lifetime_seconds` is a number, and `attributes` is `{"foo": "string"}`. The call needs an `org:admin` OAuth access token; Admin API keys are not accepted.